Starting a new Claude conversation at the point where earlier work stopped is a goal that the xTiles plugin claims to meet. The method, as its entry in the Claude marketplace puts it, is to "Pull any project back into the chat with its current state". The project here is an xTiles project, and the claim belongs to the plugin's marketplace description, which carries the tagline "Projects that keep Claude in context".